# Worked example: following one Claude Code background session from launch to report

A developer in a git repository with a remote notices that background sessions start slowly and hands the investigation to Claude Code:

```bash
claude --bg "find out why --bg sessions are slow to start on this machine"
```

**Launch.** One background session starts. The first `--bg` is the flag, and the one inside the quotes belongs to the prompt, which is delivered as typed. A prompt mentioning `--background` would be handled the same way, as would a later reply of `--bg`.

**First edit.** The session opens in the developer's working directory. Suppose the fix involves changing a project script. Before editing, Claude relocates the session to an isolated git worktree, a separate working directory under `.claude/worktrees/`. Isolation is on in this repository and no skip case applies. Other sessions can read the same checkout while writing to their own worktrees, and Claude Code now enforces the isolation for this session and its subagents.

**Locating the files.** The developer opens agent view with `claude agents` (research preview), attaches to the session, and checks its working directory, which is the worktree path.

**Saving the work.** Since code changed in a worktree Claude entered, Claude Code instructs Claude to preserve it so that it outlives deletion of the session and worktree. Claude commits without asking and pushes the branch, because a remote exists. If the task calls for a pull request, Claude opens a draft, and the row gains a `#N` label. Had the task, `CLAUDE.md`, or memory said the developer commits or pushes personally, Claude would have left git alone.

**Report.** The job closes, as every job does, with an account of what was done and where to find it: a path, a branch, a pull request, or the answer itself.